Federation set up by hand in the Claude Console does not have to be rebuilt when it moves into code. Service accounts, issuers, or rules that came from the **Connect workload** wizard stay as they are, and the infrastructure-as-code state imports them in place of recreating them. The first step is finding them through the Workload Identity Federation endpoints of the Admin API. In the Python SDK, `client.organization.service_accounts.list(limit=20)` covers service accounts, and issuers come from this call:

```python
client = anthropic.Anthropic()

issuers = client.organization.federation.issuers.list(limit=20)

for issuer in issuers:
    print(f"{issuer.id}: {issuer.name}")
```